An issue's title and body are written by whoever opens it, and that person controls their content. For that reason, a triage prompt can leave those fields out and identify the issue by number alone, letting Claude fetch the text itself. This is how the Issue Auto-Triage and Labeling example in the Claude Code Action solutions guide (`docs/solutions.md`) is built: `REPO` and `ISSUE NUMBER` are the two values it passes.

```yaml
REPO: ${{ github.repository }}
ISSUE NUMBER: ${{ github.event.issue.number }}
```